`BetaTunnelCertificate` is the object type that describes a CA certificate attached to a tunnel in the Claude API's Tunnels API. It is what Archive Tunnel Certificate (`POST /v1/tunnels/{tunnel_id}/certificates/{certificate_id}/archive`) returns after archiving a certificate. The Tunnels API is in research preview, requires the `anthropic-beta: mcp-tunnels-2026-06-22` header, and may change without a deprecation period.